The 64-domain cap in Claude Managed Agents (Beta for web domain restrictions) sets the maximum size of an `allowed_domains` or `blocked_domains` list on the agent toolset. It is counted per list. Since `web_search` and `web_fetch` each carry their own list, each tool's list can hold up to 64 domains. The cap is one of the ways Managed Agents differs from the Messages API, which uses the same field names.